gc-ai-analyst is the component of the GC AI plugin for Claude that autonomously runs a complete GC AI legal task end to end. As the plugin's Claude marketplace listing describes it, such a task can mean uploading documents, running a review playbook, or asking grounded questions. After doing the work, gc-ai-analyst reports back to the user with cited findings.